**Q: So my MCP server has two tools that both look up users, one by ID and one by email, and they look awfully alike. How do I help Claude tell them apart?**

Use the descriptions to point from one tool to the other. The `build-mcp-server` skill's tool-design reference, in the `mcp-server-dev` plugin of anthropics/claude-plugins-official, advises that when two tools are similar, each description should say when to use the other one. Its own example matches your case:

```
get_user      — Fetch a user by ID. If you only have an email, use find_user_by_email.
find_user_by_email — Look up a user by email address. Returns null if not found.
```

The `get_user` description names the situation, having only an email, in which its sibling is the right choice.